**`POST /schedules` and `POST /schedules/preview` in PagerDuty**

`POST /schedules` creates a PagerDuty schedule. Its body has a `schedule` object with `type`, `name`, `time_zone` and `schedule_layers`. Each layer holds `start`, `rotation_virtual_start`, `rotation_turn_length_seconds` and `users`, given as `user_reference` objects. The pagerduty-api skill in Anthropic's claude-tag-plugins repository shows the object in this shorthand:

```
{"type":"schedule","name","time_zone","schedule_layers":[{"start","rotation_virtual_start","rotation_turn_length_seconds":604800,"users":[{"user":{"id","type":"user_reference"}}]}]}
```

The companion call `POST /schedules/preview` dry-runs a schedule definition, showing the rendered rotation without creating anything.